**I'm new to this. What does Fountain Copilot do, and where does Claude come in?**

Fountain Copilot is the orchestration agent in Fountain's frontline workforce management platform. As Anthropic's case study describes it, users set up, operate, optimize and support their frontline operations by using natural language, while Claude coordinates actions across specialized agents. Claude also has a role in the hiring pipeline itself: it powers Fountain's automated candidate screening, which reviews applications, matches criteria and routes candidates based on fit.